Students in a high school economics class play a stock-picking game with a chat helper on Claude Opus 5.6. The teacher who built it kept the quote tool short:

```json
{
  "name": "get_stock_price",
  "description": "Gets the stock price for a ticker.",
  "input_schema": {
    "type": "object",
    "properties": {"ticker": {"type": "string"}},
    "required": ["ticker"]
  }
}
```

A definition this brief leaves Claude with many open questions about the tool's behavior and usage. In the Claude API, a detailed `description` is by far the most important factor in tool performance.

A good rewrite covers four points. It says what the tool does: retrieves the current price for a ticker on a major US exchange. It says when to use it: when someone asks for a specific stock's current or most recent price. It states what comes back: the latest trade price in USD and no other company information. And it explains `ticker`, for example "The stock ticker symbol, e.g. AAPL for Apple Inc."